**Creating an API key from `/login` in Claude Code**

When an organization insists on an API key, a Claude Code user can create one from the login flow. At the `/login` prompt, the Console sign-in options include **Create an API key**, and selecting it is the listed fix. The situation is announced by this exact Claude Code message: `Your organization requires an API key. Create one, or ask your admin.`